Hannah handles operations at a design agency and is building a Go form that helps staff label their Claude projects. To fill its first dropdown, she needs to know which kinds of labels the organization has defined.

Those label kinds are project tag keys, which the Anthropic Go SDK exposes through the beta service `client.Beta.Organization.Apps.ProjectTagKeys`. The service has only two methods of its own, and both are reads:

```go
var params anthropic.BetaOrganizationAppProjectTagKeyListParams
keys, err := client.Beta.Organization.Apps.ProjectTagKeys.List(ctx, params)

var query anthropic.BetaOrganizationAppProjectTagKeyGetParams
key, err := client.Beta.Organization.Apps.ProjectTagKeys.Get(ctx, projectTagKeyID, query)
```

`List` calls GET /v1/organizations/apps/project_tag_keys and returns `*pagination.PageCursor[anthropic.BetaProjectTagKey]`, which suits the dropdown. `Get` calls GET /v1/organizations/apps/project_tag_keys/{project_tag_key_id} and returns one `*anthropic.BetaProjectTagKey`. Hannah's form cannot create, change or delete keys through this service, since it has no such methods.